The Cost page in the Claude Console, at `platform.claude.com/spending/cost`, is where Claude API spend is tracked. It is useful to developers building on the monthly API credits included with Claude Max, Ultra, and Team plans: checking pricing and following spend on this page are among the recommended steps for using those credits efficiently.